**Q: Checking my memory of the P&L template in Anthropic's finance plugin: interest expense sits below operating income, separate from the operating expense lines, doesn't it?**

It does. The income statement template in the financial-statements skill, from Anthropic's knowledge-work-plugins repository, places interest expense in the other income (expense) block, which follows operating income (loss). That block has three lines: interest income, interest expense and other, net. Interest expense is shown in parentheses for the current and prior periods, as `($XX,XXX)`.

Operating expenses come earlier in the template and are split into their own three lines: research & development, sales & marketing, and general & administrative. Each of the two blocks closes with a total row.